Knowing that integration tests need docker, or that lint runs in CI and should be fixed before pushing, is day-one knowledge for anyone working in a repo. Claude Code can be told these things by pairing a literal command with a brief note where one is needed:

```markdown
- Build: make build
- Test: make test (unit), make itest (integration, needs docker)
- Lint: make lint (runs in CI; fix before pushing)
```

These lines sit under the Commands heading of the example CLAUDE.md, Claude's session-start context file, in Claude Academy's AI-native SDLC playbook.